# Tables, metrics and entities: three documentation standards compared

The data-context-extractor skill, part of the data plugin in Anthropic's anthropics/knowledge-work-plugins repository, generates company-specific data analysis skills. A generated skill keeps its knowledge in reference files, and data-context-extractor sets Reference File Standards for three kinds of documentation in them: table documentation, metrics documentation and entity documentation.

| Purpose of the field | Table documentation | Metrics documentation | Entity documentation |
|---|---|---|---|
| Naming or locating the subject | Location (full table path) | Metric Name (human-readable) | Entity Name (what it's called) |
| Explaining it | Description (what the table contains, when to use it) | Definition (plain English explanation) | Definition (what it represents in the business) |
| Pointing to data | Key Columns | Source Table(s) (where the data comes from) | Primary Table (where to find the entity) |
| Identifying records | Primary Key (how to uniquely identify rows) | none listed | ID Field(s) (how to identify it) |
| Connections | Relationships (how the table joins to others) | none listed | Relationships (how it relates to other entities) |
| Exclusions and warnings | none listed | Caveats (edge cases, exclusions, gotchas) | Common Filters (standard exclusions such as internal and test) |
| Remaining fields | Update Frequency (how often data refreshes), Sample Queries | Formula (exact calculation with column references) | none listed |

Table documentation is the longest standard, with seven fields. Entity documentation has six and metrics documentation has five.

Two field names recur with different meanings. Relationships describes joins between tables in table documentation, but links between entities in entity documentation. Definition is a plain English explanation for a metric, while for an entity it states what the thing represents in the business. Only the metrics standard asks for a Formula, and only the table standard asks for an Update Frequency.